The parameter types of the Claude Managed Agents resources on Amazon Bedrock (beta) show the fields of each request. `BedrockAgentCreateParams` is one of them, and it describes the request that creates an agent. Types like this come with each of the three resources that the SDK supports on Amazon Bedrock: agents, sessions and memory stores. Reading the type for an operation tells a developer what that request can contain.